A developer inherits a bot that copies orders into a restaurant supplier's desktop system. Its request sends a beta header and the screen's size in pixels, and she wonders whether this older style must be replaced today.

The bot uses `computer_20251124`, the earlier computer use tool on the Claude API. It requires beta `computer-use-2025-11-24` and is declared as a `tools` entry with `name: "computer"` plus `display_width_px` and `display_height_px`. Claude's requested action arrives in `input.action` of each call.

This tool keeps working on the models and platforms that offer it, so the answer depends on where the bot runs. Claude Opus 5 accepts it. Claude Opus 5.5 accepts it on Amazon Bedrock but returns a 400 on the Claude API and Google Cloud. The current form is the GA computer toolset, `computer_toolset_20260801`, which drops the beta header, the `name` and the display dimensions.